# What happens to your voice after you dictate to Claude

Dictation in Claude for iOS and Claude for Android involves two pieces of data, and Anthropic treats them differently. The first is the audio recording of what you said. The second is the text produced from that audio.

The text is what the conversation is built on. Dictation converts speech into a written prompt, that prompt appears automatically in the chat window, and Claude responds to it in text format. The prompt is saved as text in your chat history.

The audio has a shorter life. By default, Anthropic deletes the recording after your speech has been converted to text. Suppose you dictate "Suggest three names for a hiking club" and send it. That sentence remains in your chat history as written words, while the recording of your voice saying it is deleted under the default.

An optional alternative exists on four plans. Users on Free, Pro, Max and Ultra can choose to share their dictation recordings with Anthropic. Shared recordings help improve dictation and also voice mode, the separate feature in which you and Claude speak to each other aloud. Sharing is something the user chooses. Without that choice, deletion after conversion is what applies.

Anthropic's Privacy Policy and Privacy Center describe its privacy practices more broadly.